**From File to Running Command: The Sequence for a Claude Code Plugin Command**

The plugin-features reference in the plugin-dev plugin's command-development skill (`anthropics/claude-plugins-official`) describes several stages in a plugin command's life. Following one file, `commands/review/security.md`, shows them in order.

**First, authoring.** The command is written as Markdown and saved under the plugin's `commands/` directory, which sits beside the `plugin.json` manifest. Here the author has placed it one level deeper, in a `review/` subfolder.

**Next, plugin load.** Discovery takes place at this point and is automatic. Claude Code finds the file from its location alone, with no manual registration step.

**Then, listing.** In `/help`, the command carries a label naming its origin. The subfolder acts as a namespace, so the label takes the form "(plugin:plugin-name:namespace)" and the entry reads `/security (plugin:plugin-name:review)`. Had the file been placed directly in `commands/`, the label would have had the shorter form "(plugin:plugin-name)", as it does for `foo.md`, listed as `/foo (plugin:plugin-name)`.

**Finally, reaching the plugin's other files.** If the command needs a bundled script or template, it refers to it through `${CLAUDE_PLUGIN_ROOT}`. This special environment variable, available in plugin commands, resolves to the absolute path of the plugin directory. A reference written as `@${CLAUDE_PLUGIN_ROOT}/templates/report.md` therefore works across different installations without the author hard-coding a location. The reference describes the variable as essential for operations that span several plugin files.